Ten million input tokens plus half a million output tokens come to $50 on Claude Opus 5.6: $40 for input at $4 per million and $10 for output at $20 per million. The same volume through the Batch API costs $25, since batch requests halve input and output prices. Prompt caching has its own rates on this model, with $0.20 per million tokens for a cache read, $5 for a 5-minute cache write and $8 for a 1-hour cache write.